**I just set up the JFrog plugin in Claude Code and I'm staring at an empty prompt. What are some things I can try asking?**

The JFrog plugin's marketplace listing suggests five prompts. In them, `package-name`, `X.Y.Z`, `artifact-name` and `repo-name` are placeholders for your own values:

- "Is it safe to upgrade to package-name version X.Y.Z?"
- "Show me curation audit events from the last 7 days"
- "Which build produced artifact-name in repo-name?"
- "Which MCP am I allowed to install?"
- "Provision a new project and create a local NPM repository for it."

They cover upgrade safety, curation auditing, build origin, permitted MCP installs and project setup. The plugin needs to be both installed and authenticated before requests like these are routed through JFrog.